A developer at a furniture retailer has been asked to connect the company's support desk to Zoom Contact Center. She wants reference material that Claude can draw on while she works. The partner-built Zoom plugin in the anthropics/knowledge-work-plugins GitHub repository includes a skill for this, named `build-zoom-contact-center-app`, with the slash name `/build-zoom-contact-center-app`. Its file is `partner-built/zoom-plugin/skills/contact-center/SKILL.md`.

It is a reference skill, meant for use after a request has been routed to a contact-center workflow. Its description names the work it supports: implementing app, web or native integrations, engagement context and state handling, campaigns, callbacks, and version-drift troubleshooting. The Zoom plugin as a whole is a Claude plugin for planning, building and debugging Zoom integrations, and this skill is its background reference for Contact Center.